A cleanup that used to happen maybe once a month became weekly for one analyst at the cybersecurity company Cyera. The job was finding older posts that newer policies had invalidated. Anthropic's case study of Cyera reports that the company's privacy and GRC (governance, risk and compliance) analyst handed it to a Claude agent aimed at his back catalog. Each new publication prompts the agent to scan all he has ever posted in the domain, flag the invalidated items and open tickets assigned to the analyst.